Changing your viewpoint in the simulated room of an Apple Vision Pro simulator can be done by mouse, keyboard, or on-screen arrows in Claude Code Desktop's iOS Simulator pane, a macOS public beta. To look around, right-drag or **Control**-drag on the screen; to travel forward, back, or sideways, scroll on it. After clicking the screen, **Option** plus an arrow key looks and **Option+Shift** plus an arrow key moves. The on-screen equivalents are the **Look** pad and the **Move** pad. To get back to where you began, click **Reset view**, the arrow placed between those two pads.